**Why is Claude asking me to prove who I am? I just want to use the app.**

What you're seeing is identity verification on Claude, a process Anthropic uses to confirm who is using the service. Anthropic gives three reasons for it: preventing abuse, enforcing its usage policies, and complying with legal obligations. Its stated view is that being responsible with powerful technology starts with knowing who is using it.

Verification is being rolled out for a few use cases. The prompt can appear when you access certain capabilities, during routine platform integrity checks, or as part of other safety and compliance measures.